**Questions and answers: how example slash commands get their inputs**

These answers draw on the sample Claude Code slash commands in the command-development skill of the plugin-dev plugin, from the GitHub repository anthropics/claude-plugins-official.

*How does a command state which tools it uses?*
The `allowed-tools` frontmatter field lists them, separated by commas. Tools such as `Read` and `Grep` appear by name, and Bash is scoped to a command with patterns like `Bash(git:*)`, `Bash(npm:*)`, `Bash(jest:*)` or `Bash(kubectl:*)`.

*What does a command built on shell output look like?*
`/git-status` allows `Bash(git:*)` and embeds four calls:

```markdown
**Current Branch:** !`git branch --show-current`

**Status:** !`git status --short`

**Recent Commits:** !`git log --oneline -5`

**Remote Status:** !`git fetch && git status -sb`
```

Claude is told to turn this into a summary of changes, suggested next actions and any warnings.

*Can one command list a Bash pattern and a plain tool together?*
`/deploy` does, with `allowed-tools: Bash(kubectl:*), Read`. It checks that the environment's configuration exists, that the version is valid and that the cluster is reachable through !`kubectl cluster-info`. Its steps are to update the manifest, apply configuration, monitor the rollout, verify pod health and run smoke tests. It also has the current version documented for rollback, and ends with "Proceed with deployment? (yes/no)".

*How is a file passed in?*
Placing the `@` file-reference marker before a positional argument gives `@$1`. `/document` writes "Generate comprehensive documentation for @$1", and `/compare-files` writes "Compare @$1 with @$2".

*What does `/compare-files` ask for?*
With `argument-hint: [file1] [file2]`, it requests a structured comparison report on line differences, functional changes (breaking changes, new features, bug fixes, refactoring), impact, and recommendations for review, testing and documentation.